# Code review: a managed settings file for Claude Code's gateway

**Goal of the change:** keep local Claude Code sessions on managed machines on the company's LLM gateway, the service that forwards model requests to the provider.

**Submitted managed settings file:**

```json
{
  "env": {
    "ANTHROPIC_BASE_URL": "https://gateway.example.com"
  }
}
```

**Comment 1: half of the configuration is missing.** Shipping the base URL through managed settings is the right channel, with the gateway credential delivered through secrets tooling. Keeping sessions on the gateway takes two settings, though. Add the `allowedProviders` key, set to `["customEndpoint"]`:

```json
{
  "allowedProviders": ["customEndpoint"],
  "env": {
    "ANTHROPIC_BASE_URL": "https://gateway.example.com"
  }
}
```

With both present, Claude Code sends a local session's model requests to that URL or refuses the session. This requires Claude Code v2.1.285 or later.

**Comment 2: the change description says that nothing reaches Anthropic directly, which overstates it.** Some traffic can still go straight to Anthropic. Examples are cloud sessions when a developer has a claude.ai login, voice dictation audio when a developer has a claude.ai login and no gateway credential, and version checks and telemetry unless nonessential traffic is turned off.

**Comment 3: decide about Cowork before merging.** With Desktop signed in to claude.ai, a Cowork session that runs directly on the user's machine counts as `"anthropic"`. The revised list omits `"anthropic"`, so that session will be refused. Adding `"anthropic"` admits it, but the list then also allows sessions sent to Anthropic directly.